Linear served as Anthropic's illustration of what connectors, the links between Claude and a user's tools, change. In the July 14, 2025 announcement of the Claude connectors directory, Anthropic said a user might ask Claude to "write release notes for our latest features" and get a helpful template. With Linear connected, the user could instead ask it to "write release notes for our latest sprint from Linear." In Anthropic's example, Claude then pulls the user's actual Linear tickets and generates professional release notes that are ready to publish.